Henrike coordinates reporting at an insurance company, where the meaning of "open claim" has been revised more than once. She wants to record new business terms, keep track of how a definition changed, and see how two versions differ. A business glossary, a list of agreed terms and their meanings, is the place for this, and DataHub's MCP server includes a group of glossary tools. Available through the DataHub plugin in the Claude marketplace, they include:

```
create_glossary_term
create_glossary_term_version
get_glossary_term_versions
compare_glossary_term_versions
propose_create_glossary_term
```

Three of the five names refer to versions of a term: creating, getting and comparing them. The other two concern new terms, one to create a term and one to propose creating it. Henrike reaches these tools by adding the DataHub plugin to Claude.